The `limits[]` array in each entry of Claude's workspace rate limits list (`/v1/organizations/workspaces/{workspace_id}/rate_limits`, Rate Limits API in the Admin API) grows when `include_inherited=true` is passed. It then contains every limiter type, such as `requests_per_minute`, for which the organization has a value on that group, plus any type that the workspace overrides. No type is repeated. The value shown is the workspace's override when one is stored and the organization's value when none is, so a single entry can contain both kinds.